**Q: Am I reading it right that the claude-for-legal worker-classification skill makes it harder to land on "contractor" than on "employee"?**

Yes, the two definitions are asymmetric. In this skill from Anthropic's employment-legal plugin, Employee (W-2) is the call when the facts support employment under one or more applicable tests for the relevant purposes. Independent Contractor (1099) is the call only when the facts support contractor status under all applicable tests for those purposes. Purposes here are the legal questions the classification has to serve, such as federal payroll tax, state wage/hour or unemployment insurance. A single applicable test supporting employment meets the employee definition, while the contractor definition needs every applicable test to agree.